**Q: After rolling back a self-hosted Agent Proxy (Claude Code), how do I know that dangerous cloud calls are still being blocked?**

Read the restarted proxy's log and look for a new `agent_proxy_dangerous_cloud_calls_blocked` line. If no new line appears, the blocks are off.

Two things can go wrong in a rollback. The restore can remove or change the variable that blocks dangerous cloud calls, in which case you set it again before restarting. An older proxy can also ignore the variable. For that reason, treat the permissions of the proxy's cloud identity and of saved cloud credentials as the real limit on what cloud calls can do.